**The Claude Tag API is not the only writer of its settings**

The Claude Tag API (beta, for Claude Enterprise organizations) writes the settings that control how Claude behaves in Slack channels and workspaces. People edit those very settings too, from claude.ai or from Slack. When edits collide, timing decides the result: the most recent change is the one that stands. A value carries no extra weight for having come through the API, so automation shouldn't assume that what it stored is still in place.